**Q: Strict tool use or structured outputs? I lost forced tool calls when we changed Claude models, and I can't tell which one replaces them.**

It depends on why you were forcing the call. On a Claude model without forced tool use, `tool_choice` types `any` and `tool` return a 400 `invalid_request_error`, so both replacements start from `auto`.

- **You wanted valid tool arguments.** If the goal was tool inputs that conform to the tool's schema, use `auto` with strict tool use.
- **You wanted JSON back.** If the forced tool was a way to get the response itself in a fixed JSON shape, use `auto` with structured outputs.

A booking tool that your code executes fits the first case. An extraction job where you only ever read the resulting JSON fits the second.